A bicycle shop chain has an agent reorder parts through a supplier's desktop catalog. The prompt says only "restock what's low," and results differ from run to run, with the same wrong warehouse chosen again and again.

The agent runs Claude Opus 5.5 on the Claude API with the computer use tool (`computer_toolset_20260801`), which gives it screenshots plus mouse and keyboard control. Three prompting changes fit this job. First, define the task tightly and spell out each step: open the low-stock report, select the warehouse, enter quantities, submit. Second, because reordering repeats, add example screenshots and the tool calls from a run that succeeded. Third, move the recurring warehouse mistake into the system prompt as an explicit tip. The system prompt is also the place for instructions about any task known ahead of time.